Two model IDs have to move together when an application that uses the beta advisor tool adopts Claude Fable 5.2 or Claude Mythos 5.2 as its executor. Leaving an older advisor behind, even Claude Mythos 5.1 or Claude Fable 5.1, produces a 400 `invalid_request_error`, since an advisor may not be less capable than its executor. Roll the update out on new conversations, as it counts as an edit to `tools`. The field to update is the advisor tool definition's `model`, and its accepted values are `claude-mythos-5-2` and `claude-fable-5-2`.